The team behind a warehouse inventory assistant keeps its infrastructure on AWS and wants to check the size of each stock report before asking Claude Opus 5.6 to analyze it. A developer has to work out which AWS route to Claude allows that check.

The feature is token counting, which estimates a message's input tokens before it is sent. Three AWS offerings support it, with different model coverage:

| Platform | Models with token counting |
| --- | --- |
| Amazon Bedrock | All models, through the Messages API |
| Claude Platform on AWS | All models, through the Messages API |
| Amazon Bedrock (bedrock-runtime) | Claude Opus 4.6, Claude Opus 4.5, Claude Sonnet 4.6, Claude Haiku 4.5 |

Amazon Bedrock and Amazon Bedrock (bedrock-runtime) are separate entries, and only the latter is limited to a subset. For Claude Opus 5.6 the team can count on Amazon Bedrock or Claude Platform on AWS, but not on bedrock-runtime.